`trade-study-report` is one of the two Design skills in the Claude for Manufacturing plugin. It takes a filled-in matrix and whatever analysis exists and turns them into a ranked, cited comparison of design options. The plugin's README says the skill never invents a score for a cell that nobody filled in. It also separates hard requirements from scoring: an option that fails a hard requirement is disqualified outright, not marked down.